A catalog of product descriptions needs translating, and no user is sitting in front of a screen waiting for each one. Such work can be sent to Claude as many Messages API requests submitted together, processed asynchronously, and billed at half of the standard price. The Claude Platform feature that offers this arrangement is called batch processing, and its condition is that asynchronous results are acceptable.